The **Workspace** dropdown on the Claude Console's Members page determines what a removal affects. With a specific Claude Platform workspace selected, open the **More actions** menu (three dots) at the end of the member's row, choose **Remove member**, and click **Remove** to take the person out of that workspace. With **All** showing, **Remove member** removes the person from the whole organization instead.